**Q: Can I block Claude Code's NotebookEdit tool completely, whatever file it targets?**

Yes. Put the bare tool name in the rule, with no path in parentheses. A permission rule made of only the tool name matches every use of that tool regardless of path, and this works for `Write`, `NotebookEdit`, the legacy `MultiEdit`, `Glob` and `Grep`.

```json
{
  "permissions": {
    "deny": ["NotebookEdit"]
  }
}
```

Avoid narrowing these five tools with a path such as `NotebookEdit(docs/**)`. Claude Code accepts a path other than `*` on them but doesn't match anything against it. When you need control by path, switch to `Edit(path)` for the writing tools and `Read(path)` for Glob and Grep.